**What comes back after a Message Batch is deleted**

After the Claude API successfully deletes a Message Batch, the caller receives status 200 and a short JSON body that identifies the removed batch:

```json
{"id": "msgbatch_013Zva2CMHLNnXjNJJKqJ2EF", "message_batch_id": "msgbatch_013Zva2CMHLNnXjNJJKqJ2EF", "type": "message_batch_deleted"}
```

The batch ID shows up twice, once under `message_batch_id` and once under the deprecated `id`, and a third field, `type`, gives the deleted object type. This three-field response from the Delete a Message Batch endpoint is called a `DeletedMessageBatch` object.